**Q: My team has spent a week debating script versus CLI versus test suite for our Claude app's eval. Which structure makes an eval good?**

Structure is a minor factor. An eval is a set of input examples, a way to run the app on each, and a way to grade the outputs, and its exact shape matters much less than two judgments by the app's owner. First, you look at the inputs and can say, "yes, those are the cases I care about." Second, you look at the grades and can say, "yes, that's measuring the right thing." Pick whichever runner fits your codebase and put the team's attention on those two checks. In the `claude-api` skill, `/claude-api build-eval` requires your approval of the inputs and the grading method.